**Briefing: J.P. Morgan Asset Management (55ip) in the Claude marketplace**

J.P. Morgan Asset Management (55ip) is a connector listed in the Claude marketplace on claude.com. Its stated purpose is to let advisors "develop and analyze personalized, tax-aware portfolio transition scenarios." Access is restricted: the capability is for existing 55ip clients only.

*The problem it addresses.* A portfolio transition is the move of a client's existing holdings into a new or recommended investment strategy. Such a move can have tax consequences, and the connector is used to evaluate those potential implications before the advisor commits to a course of action.

*The technology behind it.* According to the listing, 55ip's ActiveTax Technology® enables advisors to do two things. The first is to generate personalized documents called Tax Transition Proposals. The second is to compare different realized capital-gain scenarios, meaning scenarios that differ in how much gain is locked in by selling holdings. The client's own investment preferences and tax-budget preferences are the basis for this work.

*The boundary on what it does.* The connector is an analysis tool rather than an execution tool. In the listing's words, "The 55ip MCP generates proposals only; it does not create transactions." MCP stands for Model Context Protocol. An advisor uses the resulting proposal to weigh alternatives and then decides how to proceed.